# Questions and answers: Claude Code and the Claude Enterprise IP allowlist

The IP allowlist (beta) of a Claude Enterprise organization permits access to covered apps only from listed IP ranges. Claude Code is one of those apps when users sign in with their Claude account.

**What does a blocked developer see in Claude Code?**

Claude Code shows a 403 API error with this message:

```text
Your IP address isn't in this organization's allowed range.
```

**The developer is blocked, yet their scheduled task just ran on a GitHub event. Is that a bug?**

No. Claude Code cloud scheduled tasks of a blocked user keep starting runs, both on schedule and on GitHub events.

**Will those runs end on their own after some period of being blocked?**

They have no time limit. New runs keep starting while the user is blocked.

**Is the behavior unique to Claude Code?**

Scheduled tasks in Cowork and in the unified Claude experience act the same way.

**Can the developer edit the task while blocked?**

Not in the Claude apps from outside the list. Opening or changing these scheduled tasks there requires connecting from a listed network.

**How does the organization stop new runs for just this developer?**

Two options exist. Take away any custom roles that give the developer the scheduled tasks permission, or remove the developer from the organization.

**What stops new runs for all members?**

An owner can switch off the **Scheduled tasks** setting, found in the **Remote sessions** section of the Capabilities settings page under **Organization settings** in claude.ai. Scheduled tasks that belong to Claude in Slack can keep running afterward.